**Hosting a sandbox for Claude's code execution**

*Q: I was told that if I want Claude to run Python or search the web through the API, I need to stand up my own sandbox and crawler. How much infrastructure is that?*

A: None, if you use server tools. On Claude Platform, a server tool is one that you list in the `tools` array of a `messages.create` call and that Anthropic executes on its own infrastructure. Your part is the declaration. You write no implementation for the tool and operate neither a sandbox nor a search crawler. In the Anthropic Python SDK the declaration is one entry:

```python
tools=[{"type": "web_search_20260209", "name": "web_search"}]
```

Code execution is declared in the same manner with `{"type": "code_execution_20260120", "name": "code_execution"}`.